**Q: A chat in the unified Claude experience did part of its work in the cloud. Should I pull it from the Claude Compliance API's chat side or its session side?**

Retrieve the chat with the chat endpoints (Get chat messages), which include the part that ran in the cloud. You will also find the sessions that the chat continues in when you call `GET /v1/compliance/apps/sessions/remote`, where they have the `product_surface` value `cowork_remote`.

If you export both chats and remote sessions, most of that work will appear twice. Keep both records anyway, because each can hold content that the other lacks. The remote session endpoints are available only to Claude Enterprise organizations, and coverage of some products is in beta.